**Comparison: voice language settings on Claude's mobile apps, Claude Desktop, and the web**

Voice mode (talking with Claude) and dictation (speaking a prompt to Claude) each gained language options according to Anthropic's Claude changelog entry dated December 17, 2026. The menu for picking a language is named differently across platforms, and the table sets the paths side by side.

| Platform | What is being set | Path |
|---|---|---|
| Web or Claude Desktop | Voice mode language | Settings > Capabilities > Voice > Spoken language |
| Web or Claude Desktop (alternative path) | Voice mode language | Settings > General > Voice > Language |
| Claude for iOS or Android | Voice mode language | Settings > Voice and dictation, then Language under Voice mode |
| Claude for iOS or Android | Dictation language | Settings > Voice and dictation, then Language under Dictation |

One difference lies in the labels. The first web and desktop path ends at an option called Spoken language, while the alternative path and the mobile paths use the word Language. Another difference is scope: both web and desktop paths set the language for voice mode, whereas the Voice and dictation screen on iOS and Android holds a Language option under each of the two features.

The paths vary by platform, but the release status was shared. On the date of the entry, Anthropic described non-English voice mode and dictation as a beta on all plans, and it named Free, Pro, Max, Ultra, Team, and Enterprise among them.